**Q: We've always had analysts write requirements and then handed them to designers. Doesn't the AI-native SDLC playbook keep those as two stages?**

It merges them. Claude Academy's AI-native SDLC playbook describes the traditional arrangement as two phases run by two teams: analysts formalize the idea into requirements, and designers then parse those requirements back into a design. The playbook acknowledges that the split exists for accountability, but calls it slow and lossy.

In the AI-native version, one prompted Claude session does both jobs. Claude reads `intent.md`, the file stating what was asked for, and produces a single requirements and design spec. The organization's skills (its policies for brand, security, compliance and UX) constrain the output, and Claude flags areas of concern.